**Our company moved Claude Desktop to a different third-party setup. Will my old chats show up by themselves?**

They can. Claude Desktop on third-party (3P), the mode that uses your organization's own inference provider, has an automatic copy. It takes the chats, tasks, and Code sessions that the app stored on this same computer under an earlier third-party configuration and copies them into your history.

Whether the copy runs depends on how your organization is deployed. If it is managed from the Enterprise Admin Console, the default is on or off according to the inference provider, and your administrator can change that default. In every other deployment, nothing is copied automatically unless your administrator turns the feature on. If your old sessions don't appear, ask your administrator which setting applies.